Streaming and low-latency work in a Claude Code plugin benefits from messages flowing both ways in real time, and the Model Context Protocol (MCP) server type that provides this is WebSocket, according to the plugin-dev toolkit. The minimal configuration, shown with an example URL, sets the type to `ws` and uses a `wss://` address:

```json
{
  "realtime": {
    "type": "ws",
    "url": "wss://mcp.example.com/ws"
  }
}
```

Credentials are added through a `headers` object holding values such as `"Authorization": "Bearer ${TOKEN}"` and `"X-Client-ID": "${CLIENT_ID}"`.